# Worksheet: reconciling environment keys against your own history

An environment key is the credential that a worker uses to authenticate in self-hosted Claude Managed Agents. Restoring a database backup resets these keys to their state at backup time, so compare what the restored server holds with what you did afterward. The commands assume that your client is pointed at the restored server on `http://127.0.0.1:8400` and that you are in the old archive's top directory.

**Part 1: collect the current state.** Get the environment IDs from `ant beta:environments list`. Run `list-keys` for each one, supplying the ID as `-env`:

```bash
echo "$ANTHROPIC_API_KEY" | ./cma-server-admin list-keys \
  -base-url http://127.0.0.1:8400 -env env_01595EKxaaTTGwwY3kyXdtbs \
  -key-file - -all
```

**Part 2: sort the keys.**

| What you did after the backup | State after the restore | Subcommand |
|---|---|---|
| Revoked the key | It works again | `revoke-key` |
| Created the key for your own workers | It is gone | `mint-key` |

**Part 3: act on the first row.** Each key that you had revoked needs revoking again, with its `etok_` ID as `-key-id`:

```bash
echo "$ANTHROPIC_API_KEY" | ./cma-server-admin revoke-key \
  -base-url http://127.0.0.1:8400 -env env_01595EKxaaTTGwwY3kyXdtbs \
  -key-id etok_01AbCdEfGhIjKlMnOpQrStUv -key-file -
```

**Part 4: act on the second row.** Issue a new key and give it to the workers whose key is missing:

```bash
echo "$ANTHROPIC_API_KEY" | ./cma-server-admin mint-key \
  -base-url http://127.0.0.1:8400 -env env_01595EKxaaTTGwwY3kyXdtbs -key-file -
```

All three subcommands are run with `$ANTHROPIC_API_KEY` piped in and `-key-file -` set.